**Q: Good/bad ratings aren't enough for my diagnostics. Where do actual latency and packet loss numbers come from in the Zoom Meeting SDK for Windows?**

They come from `ISettingService`. The service quality example in the Zoom plugin for Claude, found in Anthropic's `knowledge-work-plugins` repository, creates that service with `CreateSettingService(&settingService)`. It then calls `settingService->GetStatisticSettings()` to get an `IStatisticSettingContext*`, the object that answers statistics queries. Both pointers are null-checked before use:

```cpp
ISettingService* settingService = nullptr;
CreateSettingService(&settingService);

if (settingService) {
    IStatisticSettingContext* statsSettings = settingService->GetStatisticSettings();

    if (statsSettings) {
        ASVSessionStatisticInfo videoInfo;
        statsSettings->QueryVideoStatisticInfo(videoInfo);
    }
}
```

After the query, the example prints latency and packet loss from `videoInfo`.